**I've heard Remember can keep Claude's style consistent between sessions, not only recall past work. Is that right?**

That's right. Besides its session logs, the Remember plugin for Claude Code lets you define a persistent identity file. Its purpose is to have Claude maintain a consistent personality and consistent conventions across sessions. The identity file is optional and is something you define yourself, whereas the plugin's tiered daily logs are produced automatically from your conversations. The logs carry what happened, such as files changed and decisions made, while the identity file covers Claude's personality and conventions.